**Why a timed-out retry may have spent the credit**

A retry times out after a Claude API refusal, and the next attempt can't redeem the same fallback credit (beta) token. This can happen when the token allows one use, since a failure such as a timeout may use it up silently. Such tokens also limit the retry's form. It must carry the entire conversation plus the `system` and `tools` in effect, and it must start a new thread or involve none, as a continue request doesn't qualify. These rules apply to refusals of requests that use message threads.